The region entered in the Claude Console's **Connect storage** dialog decides where you create every AWS resource for customer-owned storage on Amazon S3, a feature of Enterprise Frontier Safeguards (beta). It takes precedence over the header of the setup file that the dialog supplies, even when that header names another region. For a new bucket, run only the file from the dialog. That file creates seven IAM roles, through which Anthropic accesses the bucket.